**Decision guide: which TypeScript Agent SDK type answers the question?**

Several small types in `@anthropic-ai/claude-agent-sdk` describe the account, the MCP servers and the way a request was served. The question being asked determines which one applies.

**"How is this MCP server configured?"**
The answer has the type `McpServerStatusConfig`, the configuration that `mcpServerStatus()` reports. One union spans all of the MCP server transport types:

```typescript
type McpServerStatusConfig =
  | McpStdioServerConfig
  | McpSSEServerConfig
  | McpHttpServerConfig
  | McpSdkServerConfig
  | McpClaudeAIProxyServerConfig;
```

**"Who is authenticated, and through which backend?"**
Turn to `AccountInfo`. It can supply the user's `email`, `organization` and `subscriptionType`, along with `tokenSource`, `apiKeySource` and `apiProvider`. All six are optional strings. A value such as `"bedrock"` or `"firstParty"` in `apiProvider` tells you the API backend.

**"Which strings are valid configuration scopes in `ConfigScope`?"**
There are three:

```typescript
type ConfigScope = "local" | "user" | "project";
```

A value like `"managed"` or `"enterprise"` does not fit this type.

**"Did the usage come from the priority or batch tier?"**
Check `service_tier` on `Usage`, the token statistics type. It holds `"standard"`, `"priority"`, `"batch"` or `null`.

**"Was it served at fast speed?"**
That is a separate `Usage` field, `speed`, whose possible values are `"standard"`, `"fast"` and `null`. `"fast"` is never a `service_tier` value, and `"priority"` is never a `speed` value. Both fields are nullable on `Usage`, so a `switch` over either one needs a `null` branch.